**Change-review minutes: two proposals affecting a Linked billing app**

The team runs a hypothetical product that bills Claude usage to customers through Linked billing. Some customers have single-tenant deployments containing code that the team doesn't fully control.

**Proposal 1: archive an old workspace during cleanup.** *Rejected for now.* The workspace turned out to be the one set as the OAuth app's default. Requests made with a customer's access token run in that workspace, and archiving it revokes every token it contains. The single-tenant deployments would lose their credentials.

**Proposal 2: retire the operator service account and use customer tokens for everything.** *Rejected.* The reviewers gave two reasons.

First, the credential should match who runs the calling code. A customer's own OAuth access token suits code outside the team's full control that serves one customer, such as a single-tenant deployment or an agent's sandbox. Where every customer-billed request comes from the team's back end, billing customers as the operator service account is sufficient and per-customer credentials are unnecessary.

Second, some traffic has to go out as the operator service account regardless:

- calls to endpoints other than `/v1/messages`, `/v1/chat/completions`, `/v1/messages/count_tokens` and the Models endpoints, because a customer token works only on those;
- requests that the team pays for itself;
- requests using billable code execution, which can't bill a customer.

**Standing note.** Per-customer credentials come from Claude Platform OAuth, a Beta Service. It is prerelease software covered by the team's agreement with Anthropic, such as the Commercial Terms of Service, along with the Service Specific Terms. It might not be fit for production use, and its behavior, parameters and endpoints can change while the beta lasts.